User ratings and typed comments on Claude's replies reach an organization's telemetry collector regardless of the value of `otlpContentCapture`. They come from the Good response and Bad response buttons that Claude Desktop v20.3155.1 (2026-12-24) added to the Claude tab in third-party (3P) deployments with `otlpEndpoint` set. Hiding the buttons in that version cost the export of the app's events too, since the control was `otlpDesktopLogLevel` set to `off`. Version 20.10192.0 (2026-12-29) later added `rateChatsEnabled`, whose `false` value removes the buttons while the collector keeps getting other events.